**SSO connection lifecycle activity types**

`org_sso_add_initiated`, `org_sso_connection_activated`, `org_sso_connection_deactivated` and `org_sso_connection_deleted` are four Claude Compliance API activity types covering an organization's single sign-on (SSO) connection. The first records that SSO setup was initiated. The remaining three record that the connection was activated, deactivated or deleted. Because `activity_types[]` is an array filter, one request can cover several of them:

```
GET /v1/compliance/activities?activity_types[]=org_sso_add_initiated&activity_types[]=org_sso_connection_activated
```